**Worked example: filling in the Binder Gauntlet statement for a Slurm-based team**

Suppose a protein engineering department with six named staff and an on-premises Slurm cluster wants to follow the Binder Gauntlet guide from Anthropic's anthropics/life-sciences repository. It must adapt the guide's template use case statement before declaring it to the program that grants model access.

The template opens with protein engineers, computational biologists and structural biologists using the program's model, from Claude Code, to drive open-source protein-design and structure-prediction software. The department enters its name and "6" for the staff count. Of the three bracketed compute choices, it keeps the on-premises Slurm cluster and deletes the Kubernetes cluster with GPU nodes in its own tenant and the GPU workstations. It retains the wording that sessions are interactive and GPU steps run as batch jobs, since the guide says this helps a reviewer see why long tool-driving sessions send out job scripts and bring back large result tables.

The workflow sentences contain no brackets. They have the model read experimental structures of a target domain, propose a binding site with a stated rationale, and run backbone-generation and sequence-design tools to make miniprotein candidates of roughly 50 to 120 residues.

For targets, this department works only on cytokines and their receptors, so it names that class. The guide notes that reviewers read "named targets in our discovery portfolio" alongside the list. Inputs remain public Protein Data Bank entries and UniProt records, followed later by unpublished in-house structures of the same kinds of target. Because its first runs use only the sample target, the department adds that initial evaluation uses public PD-L1 structures fetched from the Protein Data Bank by the guide's sample script.

A contract research organisation will express and assay the designs. The results paragraph says so and omits the company's name, as the guide advises.